`GET /v1/sessions/{id}/events/stream`, the session-level stream of Claude Managed Agents (beta), accepts `event_deltas[]` to deliver live previews, meaning assistant text sent while it is being generated. Its previews are limited to the session's primary thread. The second endpoint that takes the same parameter is `GET /v1/sessions/{sid}/threads/{tid}/stream`, which previews the one session thread identified by `{tid}`. In both cases a connection previews only the thread that it is reading.